About 30 to 50 tool definitions is the range past which a main agent should stop carrying every tool up front. Folding subagents hands their tools to the main agent, so the count can climb, and above that range the less common tools go behind tool search and load when needed. The advice comes from step 3, the fold step, of Anthropic's single-agent-loop-kit.